**Choosing a browser feature by configuration source**

The place where a Claude Desktop on third-party (3P) deployment gets its configuration decides which browser feature fits. Deployments configured through MDM, a local file, or a bootstrap server don't use the work-account sign-in to Claude Desktop, so their option for web work is the built-in browser. Organizations managed from the Enterprise Admin Console do use that sign-in, and they are the only ones that can run the extension that depends on it, Claude in Chrome.